An event-planning app gives each draft itinerary its own working conversation with a Claude agent. When an organizer discards a draft, the Go backend only hides the row in its database, and the developer wants the matching run removed on Claude Platform too.

In Claude Managed Agents that run is a session, created with `client.Beta.Sessions.New` from an existing agent and an environment. The Anthropic Go SDK removes one with `client.Beta.Sessions.Delete`, which takes the session ID as its positional argument and an empty `anthropic.BetaSessionDeleteParams{}`:

```go
_, err = client.Beta.Sessions.Delete(ctx, session.ID, anthropic.BetaSessionDeleteParams{})
if err != nil {
    panic(err)
}
```

The discard handler needs the session ID, so the app should store `session.ID` alongside the draft when the session is created. The example ignores the first return value and checks only `err`.